**`"budget": null` spelled in nine tools**

`"budget": null` removes the per-run spend cap from a Claude Managed Agents (beta) deployment, and a cap can be set again later. The CLI and each SDK express the null differently:

| Tool | Syntax |
| --- | --- |
| CLI | `--budget null` |
| Python | `budget=None` |
| TypeScript | `budget: null` |
| Ruby | `budget: nil` |
| C# | `Budget = null` |
| Java | `.budget(Optional.empty())` |
| Rust | `.budget(Nullable::Null)` |
| Go | `Budget: param.NullStruct[anthropic.BetaManagedAgentsBudgetLimitParam]()` |
| PHP | `requestOptions: ['extraBodyParams' => ['budget' => null]]` |